A data scientist left Fatima's company last month and was removed from its Claude Enterprise organization. His old team now asks which Claude add-ons he kept in his personal collections, and Fatima, the administrator, doubts that she can still search by someone who is gone.

She can. The List Plugins endpoint of the Claude API, `GET /v1/organizations/plugins`, has an optional `owner_user_id` query parameter that returns only the Plugins in one member's personal plugin marketplaces. The value is the member's ID, prefixed `user_`, and a removed member's ID is accepted.

```bash
curl 'https://api.anthropic.com/v1/organizations/plugins?owner_user_id=user_01WxYzAbCdEfGhJkMnPqRsTu' \
    -H 'anthropic-version: 2026-10-21' \
    -H "Authorization: Bearer $ANTHROPIC_API_KEY"
```

The Plugins API exists only for Claude Enterprise organizations. It is not available to Claude Platform (Claude Console) organizations or where HIPAA readiness is enabled.